**Opening a file that Claude's search found in VS Code**

After a search by Claude in VS Code, the files it turned up became links listed beneath the tool row, and each count stated what it was counting. This held for the extension's new look and arrived on December 3, 2026, in Claude Code 2.1.336. The rows that received the change were those for the Grep and Glob tools.